Approve Connector Request, a beta endpoint for Claude Enterprise organizations, has a rate limit of its own. Approvals that enable a connector are limited for each organization, beyond the request limits of the Admin API. When the endpoint returns a `429`, the call changed nothing: no connector was enabled and no member was approved.